**Q: My understanding is that if I overrule Claude for Manufacturing's recommended bid, it records my choice without pushing back. True? And does it check who I am?**

True, and it doesn't check. Under the `supplier-quote-request` skill, a decision that goes against the recommendation is recorded without argument, along with your reason if you gave one. The record carries this field:

```
follows_recommendation: false
```

On identity, the skill tells Claude to ask for a name when none was given. The `decided_by` field holds the name the buyer gives, exactly as given. It is not verified, and the skill says it does not need to be.